**Q: We just created a Claude organization. Does somebody need to switch on MCP support before our Messages API requests can reach remote MCP servers?**

No action is needed, because the setting that controls this starts switched on. It is called **Allow access to the MCP connector**, and it sits on the **Capabilities** page of the Claude Console (https://platform.claude.com/settings/capabilities). An organization admin decides whether it stays on.

The MCP connector is the beta feature that lets a Messages API request name remote Model Context Protocol (MCP) servers in `mcp_servers`, with no separate MCP client. If an admin changes the setting, allow up to an hour for the new value to apply. The setting exists on the Claude API, Claude Platform on AWS, and Claude Models on Google Cloud (Anthropic managed).